A postdoc setting up binder design on his university's Kubernetes cluster needs his jobs to land on the machines with GPUs, and he does not know how those machines are marked.

The cluster README for Route B of Binder Gauntlet, Anthropic's plugin for de novo miniprotein binders, lists two things to find out. The first is the GPU resource name that the device plugin advertises, which is `nvidia.com/gpu` unless the platform team says otherwise. The second is the set of node labels and taints on the GPU pool, which become the Job's `nodeSelector` and `tolerations`. These vary by cloud and by site. If his role is allowed to read nodes, this command shows them:

```
kubectl --context <ctx> get nodes --show-labels
```

If the role cannot read nodes, the README's advice is to ask.